**When I restart a Claude message thread with an updated tool list, I should copy the history verbatim, thinking blocks included, so no reasoning gets lost. Correct?**

Not on a model with preserved thinking. Changing `tools` or `system` on a message thread (beta, header `message-threads-2026-08-12`) means sending the full conversation in a new create request. On such a model, the change invalidates the conversation's existing `thinking` and `redacted_thinking` blocks, and sending them can return a 400 error that says "bound to a different conversation". Remove those blocks from the create request. Keep them out of any later replay too, such as the one you send after a 404 `thread_not_found`. The model then answers without that earlier reasoning.